# Code-based grading

Code-based grading is an evaluation technique for prompts that ask Claude to generate code through the Claude API. It goes beyond asking whether a response makes sense and adds two checks on the generated output: that the code has valid syntax, and that it follows the correct format. The Claude Academy course Building with the Claude API teaches the technique in Python, applying it to outputs that are supposed to be Python, JSON or a regular expression.